A supervising associate wants to open a proof chart, hover over a cell and see the exact testimony behind it, then tick off what she has checked. The /claim-chart skill, part of the litigation-legal plugin in Anthropic's claude-for-legal GitHub repository, lays out its spreadsheet for that workflow. It first tells Claude to ask whether the team works in Excel or Google Sheets. The layout follows the corporate-legal plugin's `tabular-review` skill: the same cell-level citation model, state-based color coding, `Verified` column and schema sheet.

Each element gets one row, or one row per element × target when several targets are compared. Every evidence column is paired with a hidden source column holding the verbatim quote and pin cite (the exact page, line or paragraph reference). Excel cell comments or Sheets notes show the quote on hover. A `Verified` column per evidence column starts blank, and the reviewer marks it.